A fleet-maintenance planner resends declined Claude requests by copying the request body and swapping in another model. Some of those copies are rejected outright.

The fallback model validates a retry as it would any request, so each field that depends on the model needs a check. Set `model` to the fallback model's ID on the platform in use. Set `output_config.effort` to one of the effort levels that the fallback model has. Keep async tools only if the fallback model supports them.

Forced tool use shows how models differ: Claude Haiku 5.5 accepts it and Claude Sonnet 5.5 rejects it, so a copy moving from the first to the second can't keep it. One more limit applies when the retry redeems fallback credit with a token. It may then change only what the rules on fields that must match allow.